**Our AWS role connection in Claude Tag keeps failing and I've rechecked the trust policy twice. I assumed Anthropic doesn't need anything from our AWS account. Right?**

They do ask for one thing from AWS: the CloudTrail event. When a federated agent access problem with an AWS role connection goes to your Anthropic account team, the CloudTrail event is the record to include. If AWS STS refused to issue credentials for Claude's token, CloudTrail typically shows an `AssumeRoleWithWebIdentity` event for the role with an error code such as `InvalidIdentityToken` or `AccessDenied`.

Attach the event to the usual details: organization name, channel, time of the failing request with its time zone, and the error text Claude reported, including the HTTP status and the connection's name where shown. Never send a token itself.